An engineer on a hotel-booking chatbot must tell Claude Platform which address vouches for the company's Idira-issued tokens, and would rather look it up than guess.

Workload Identity Federation needs the issuer URL of the Idira Secure Workload Access (SWA) trust domain. The Secrets Manager API returns it. Set `TOKEN` to a Secrets Manager access token, replace `acme` with the tenant subdomain, and replace `prod.example.com` with the trust domain name:

```bash
curl -sS "https://acme.secretsmgr.cyberark.cloud/api/swa/trust-domains/prod.example.com" \
  -H "Authorization: Token token=\"$TOKEN\"" \
  -H "Accept: application/x.secretsmgr.v2+json"
```

Find `jwt.discovery_endpoints.oidc_discovery_url` in the response. That value ends in `/.well-known/openid-configuration`. Remove that ending, and what remains is the issuer URL to register as the federation issuer in the Claude Console.